Step 1 of the use-case-triage skill in Anthropic's ai-governance-legal plugin (claude-for-legal repository) is "Understand the use case". If the description is vague, Claude asks five questions. What is the AI doing: generating content, making a decision, surfacing recommendations or automating a task? Who or what is it acting on: employees, customers, third parties or internal data only? Is a human reviewing the output before anything happens, or is it automated? Which vendor or tool is proposed? Is it internal-only, or does it touch customers or other external parties?